**One fix or two for a stalled connector review?**

*Q: I'm writing our internal runbook for sign-up from your connector. Can I cover blocked and canceled review requests with a single line that says "resubmit later"?*

Write two entries, because the remedies differ:

- **Canceled request:** A change to the OAuth app started a review, and the connectors returned to **Test link only** or **Not approved**. Request the connector review again after the app's review ends.
- **Blocked submission:** The Claude Console organization has a data setting such as zero data retention, HIPAA readiness or a customer-managed encryption key. Connectors can't be submitted in the Console, so contact Anthropic support.

Note in the runbook that this feature, which offers **Continue with Claude** to people adding your connector, is in beta and can change.